# Questions and answers: diagnosing Claude Code behavior (2.1.243 and 2.1.246)

**Which of my `/loop` tasks is using the most tokens?**
Run `/usage` and read the Loops breakdown, added in Claude Code 2.1.243 so that runaway or chatty loops are easy to spot. For every loop it gives the run count, total tokens, tokens per run and last run.

**Why do I see fewer lines from an idle loop?**
Version 2.1.243 folds back-to-back wake-ups where Claude has nothing to do into a single terminal line.

**Why did `/goal` stop checking in on my background work?**
From 2.1.246, an idle session starts at most three check-ins on long-running background work for each goal. Your next message allows another three.

**My `managed-settings.json` exists, so why isn't it applied?**
A managed source with higher precedence may be active. Look at `/status`: since 2.1.243 its `Skipped sources` line names the managed settings sources that are present but not applied for that reason.

**Why did the plugin fields in our OpenTelemetry data change?**
Release 2.1.246 changed the plugin events for plugins synced from claude.ai. The `plugin_id_hash` value now reflects the plugin's real marketplace, and admin-installed plugins report `admin-install` in `enabled_via`.